A redirect URI and a state store value are configured for just one of the two clients in the Multi-Client Pattern example of the Zoom plugin's rivet-sdk skill. The Zoom Rivet `ChatbotClient` receives only its credentials and a port. The `TeamChatClient` receives those as well, plus a nested block that reads `RIVET_REDIRECT_URI` and `RIVET_STATE_STORE_SECRET` from the environment. That extra block is named `installerOptions`:

```javascript
installerOptions: {
  redirectUri: process.env.RIVET_REDIRECT_URI,
  stateStore: process.env.RIVET_STATE_STORE_SECRET,
},
```